**Q: We're a small company with no outside counsel. If the written-consent skill in the claude-for-legal corporate-legal plugin stops a same-day consent on a major action, does it suggest where to find a lawyer?**

It does. The stop message that the skill shows for a major action with a same-day signature request says that your professional regulator can point you to a lawyer referral service, and that the service can find a lawyer same-day if needed. It names regulators by jurisdiction. For the US it gives the state bar, and for England & Wales the SRA or Bar Standards Board. For Scotland, NI, Ireland, Canada or Australia it gives the Law Society. Users elsewhere are directed to their jurisdiction's equivalent.